A finance analyst named Tomás wants every Claude project at his company labeled by department so he can sort them for a quarterly review. Before asking engineering to build a script, he wants to know whether labeling projects programmatically is available to them.

The feature that fits is project tags, set through the Update Project Tags endpoint (`POST /v1/organizations/apps/projects/{claude_project_id}/tags`) of the Claude Admin API. Two conditions decide whether Tomás can use it. First, the Admin API for project tags is in beta and is offered to eligible Claude Enterprise organizations, so his company needs to be one of them; an organization without access to project tags gets a `404` back. Second, even inside an eligible organization, not every project can have tags. His plan should allow for some projects that can't be labeled this way.